Automatic retries in the Anthropic PHP SDK repeat a failed Claude API request up to two times by default, which makes three attempts in all. Only certain errors qualify: connection errors, timeouts, 408 Request Timeout, 409 Conflict, 429 Too Many Requests, and 5xx server errors.